Contractors come and go at a game studio, and a producer wants one script to bring people into the studio's Claude Console organization, adjust what they are allowed to do, and take them out when a project ships.

Three Admin API requests cover organization membership:

```
POST   /v1/organizations/invites           # invite someone
POST   /v1/organizations/users/{user_id}   # change a member's role
DELETE /v1/organizations/users/{user_id}   # remove a member
```

All three are sent to `https://api.anthropic.com`. Each one changes who has access, so Claude Platform treats it as a sensitive action. The script should authenticate with a short-lived access token that has the `org:admin` scope. An API key can't perform sensitive actions by default, so the producer should plan for the token from the start, including for the offboarding step that deletes a member.